Twenty-three tools appear on the Claude marketplace page of one company research plugin. The list opens with `GetAccountInformation`, `GetMyCompanyProfile` and `LogOut`, and it ends with `Query` and `ListTables`. The 18 entries between them cover technologies, organizations, organization lists, contact lists, jobs and people. This tool set belongs to Sumble, the plugin whose tagline reads "Deep research any account's teams, tech, and people".